Svetlana joined a consultancy and moved her personal Claude account into the firm's existing organization. Soon after, a former client asked why the **Public** link to a Claude Code session she'd shared with him was broken, and whether she could switch it back on.

She can't. Many broken share links have a fix, but some are gone for good. A Claude Code session link can't be restored when it was **Public** and the sharer then moved their personal account into an existing organization, which is Svetlana's case. The same holds if the session was deleted, or if it became one that can't be shared, meaning a session that may hold content recipients shouldn't see. In any of these three situations, Svetlana can stop hunting for a setting that would revive the old URL.